**I figured `claude agents --add-dir a b c` would give my sessions three extra folders. What am I doing wrong?**

The space-separated form isn't supported by `claude agents`, the command that opens Claude Code's agent view (research preview). Repeat the flag once for each value:

```bash
claude agents --add-dir a --add-dir b --add-dir c
```

`--add-dir <path>` grants file access to an additional directory. The same one-value-per-flag rule covers two other flags: `--plugin-dir <path>`, which loads a plugin from a local directory, and `--mcp-config <file-or-json>`, which loads MCP servers from a config file or a JSON string. To load two plugins, for instance, write `--plugin-dir` twice, each time followed by one path.